Late on a Friday, Grace discovers that one of the six plugins synced from her nonprofit's repository is misbehaving. She is the Owner of their Claude Team organization, and her first idea is to disconnect the whole repository for the weekend and reconnect it on Monday.

That would be destructive. In Claude's **Organization settings**, **Delete source** on a marketplace (the repository or catalog that plugins come from) permanently deletes every plugin in that marketplace for every member. To hide one broken plugin during a fix, Grace opens its row menu on the **Inventory** tab or **Plugins** page, selects **Default access**, and chooses **Not available**. Any outer plugin whose folder contains it needs the same value, as does any Enterprise group with its own **Group access…** setting for it. She restores availability after the fix syncs.